`web_tools.blocked_domains` (`CMA_WEB_TOOLS__BLOCKED_DOMAINS`) names domains that no agent can read through `web_search` or `web_fetch` on a self-hosted Claude Managed Agents server. The alternative is `web_tools.allowed_domains` (`CMA_WEB_TOOLS__ALLOWED_DOMAINS`), which names the only readable domains and covers each entry's subdomains. A server uses one list or the other, not both. Page size has its own setting: `web_tools.max_content_tokens` (`CMA_WEB_TOOLS__MAX_CONTENT_TOKENS`), with no default, is the most tokens of one fetched page that `web_fetch` returns to the model.